**Authenticating a review case request on Google Cloud**

On Google Cloud (Anthropic managed), the bearer credential for listing compliance review cases is a Google access token. The header has the same `Authorization: Bearer` form as the direct Claude API call to the beta List Review Cases endpoint, but `$ANTHROPIC_API_KEY` is not what fills it. The value is produced when the request is made, by the command `gcloud auth application-default print-access-token`.

```bash
curl https://claude.googleapis.com/v1/projects/$ANTHROPIC_GOOGLE_CLOUD_PROJECT/locations/global/claudeOrganization/invoke/v1/compliance/review/cases \
    -H 'anthropic-version: 2026-10-21' \
    -H "Authorization: Bearer $(gcloud auth application-default print-access-token)"
```